Dynamic workflows in Claude Code can be started in either of two ways. The user can ask Claude to create a workflow, or the user can turn on the ultracode setting. A dynamic workflow is a run in which Claude writes an orchestration script and sends work to parallel subagents. As of Anthropic's May 28, 2026 announcement, the feature was a research preview limited to Max, Team, and Enterprise plans.